Players of a chess-coaching app can tap "deep analysis" in the middle of a lesson. The developer planned to swap in a different model and an extra skill at that moment, inside the same conversation.

Claude Managed Agents (beta, header `managed-agents-2026-04-01`) does not allow that swap. After a session is created, only the agent's `tools` and `mcp_servers` can change. The `model`, `system` and `skills` values stay as they were at creation.

What fits is agent configuration overrides, which are supplied when a session is created and let it run with `model`, `system` or `skills` values other than the agent's. The app can ask for the lesson type up front, or start a new session with overrides when the player taps the button. For added instructions alone, a `system.message` event can append system-level guidance mid-session on models that support it.